**Q: My run with `beta.messages.toolRunner` finished, but the browser is still open. I thought the runner cleaned up its tools when the loop ended. Is this a bug?**

It's intended behavior. In the Anthropic TypeScript SDK, the beta tool runner never closes a browser toolset (`browser_toolset_20260801`) instance. Closing is your job, and you do it by calling `browser.close()` on your driver instance.

The benefit is reuse: since the runner leaves the browser open, one instance can serve several runs. Construct the driver once, pass it as `tools: [browser]` to each run, and close it after the last one. A `finally` block makes sure the close happens even when a run throws:

```ts
try {
  // one or more toolRunner runs with tools: [browser]
} finally {
  await browser.close();
}
```